Lena manages a bakery and would like a simple view of which products sell on which days. She has heard that Claude can build such things, but she has never tried and doesn't know what to type first.

Kevin Martin's article "How the Claude Code team uses Artifacts" suggests a starter template for people who have never made an artifact, its term for anything Claude makes for you, such as a document, dashboard, prototype, or small interactive tool:

```
Make an artifact that shows [what you want to see].
```

The bracketed part is a placeholder for her own description, since an artifact is made by asking Claude for one and describing what it should show. Lena might write "Make an artifact that shows my product sales by day of the week." When the first version comes back, she can ask for changes in plain language.